**Worked example: a mobile app that is a confidential Sign in with Claude client**

A note-taking company ships a mobile app backed by a server. Its Sign in with Claude (beta) registration is a confidential client, and the server holds the client assertion, a short-lived JWT that authenticates the client. The sign-in must complete on the phone that started it.

1. **Start.** The app generates `state`, `nonce`, and the code verifier (the PKCE value later sent with the code), stores them on the phone, and opens the authorization URL in a browser. The values go in the URL itself. A pushed authorization request, which keeps values out of the browser, needs the client assertion, and the app doesn't have it.
2. **Return.** The redirect URI is the company's own HTTPS address that opens the app. After the user approves, the app receives the callback and checks `state` and `iss` itself. For the case where that address loads in a browser, the company's server is set up to throw the code away and redirect to an error page.
3. **Hand-off.** The app sends its back end four things: the code, the code verifier, `nonce`, and the redirect URI.
4. **Server work.** The back end exchanges the code, validates the ID token, and creates or links the account. It returns the session in the response body and sets no cookie for it.

Suppose the token's `sub`, the user's identifier for this app, is new. The back end searches accounts by the `email` claim ignoring case and rechecks every result in code, since a loose database match could expose another person's account.

Had the company registered a public client, the app would have done the exchange, validation, and linking on the phone.